Cron can schedule the Accounting Email Listener, a Python Gmail script in the email-agent demo of anthropics/claude-agent-sdk-demos, for periodic checks. Run `crontab -e` and add an hourly line that changes into the email-agent directory and runs the script, with the path replaced by the directory's actual location:

```bash
0 * * * * cd /path/to/email-agent && /usr/bin/python3 accounting_email_listener.py
```

Single run mode suits this setup: calling `listener.run_once()` in the script's `main()` function makes it run once and exit.